# Design note: two security blocks whose effects outlast the fix

In Claude Desktop on third-party (3P), two helper components have fallbacks that keep the app usable when endpoint security software blocks them. In both cases, adding an allow rule later may not undo the result, so the rules belong in place before rollout.

## macOS: the fixed-path copy of the agent helper

The agent helper is the signed binary that runs chats, tasks, and Code sessions. A Code session on a Mac can start it from a copy in the `claude-code-fixed` folder. If security software blocks the copy, one Code session can fail to start. From then until the user restarts the app, Claude Desktop uses the helper at its regular path in the `claude-code` folder. Should the copy remain blocked at the app's next check, no copy is used for 90 days, whether or not the folder is allowed in the meantime.

An allow rule by signing identity prevents this, because the copy's Team ID and Signing ID are identical to the helper's. Administrators who allow by path need to allow the whole `claude-code-fixed` folder.

## Windows: the data folder program

For a user with no data yet, `claude-make-data-folder.exe` creates the application-data directory. The app runs it in version 7.37095.0 or later, on Windows 10 version 21H2 or later and on Windows Server 2022, but not with the Microsoft Store package. It sits in the installed app's `resources` folder and is published by `Anthropic, PBC`.

Blocking it does not stop the app from opening. That user's data is kept inside the app package instead:

```
%LOCALAPPDATA%\Packages\Claude_pzs8sxrjxfjjc\
```

The data does not move when the program is allowed later.